**A spot on the screen or a known element**

Dmitri automates a booking site for a travel agency. Some clicks must land on a position in a map, and others must hit a particular button on the page. He asks whether a click can be aimed in both ways.

In the browser toolset of the Claude Messages API, the type that says where to act is `BrowserClickTarget`, and it takes one of two forms. A `BrowserCoordinateTarget` is a viewport coordinate, a point measured in viewport pixels:

```json
{ "type": "coordinate", "x": 320, "y": 180 }
```

A `BrowserRefTarget` is an element reference, taken from a prior `read_page` or `find` result:

```json
{ "type": "ref", "ref": "ref_7" }
```

Each form has its own fixed `type` value, so Dmitri's code can check for `"coordinate"` or `"ref"` to see which one it has. The map position suits the first form and the button suits the second.